**I assumed the Claude API SDKs only retry on 429. Is that right?**

No, the list is wider, and a response header can override it. After each failed attempt, the SDK first looks for an `x-should-retry` header on the response. Its value is `true` or `false`, and when the header is there, the SDK does what it says.

Without that header, the SDK retries these failures:

- connection errors
- timeouts
- status 408
- status 409
- status 429
- status 500 and above

A 500 response carrying `x-should-retry: false` therefore isn't retried, even though 500 is on the default list. The Go SDK has one exception worth knowing: it retries some create methods in fewer cases than these.